**Worked example: an inventory of memory stores on Google Cloud (Anthropic managed)**

An engineer wants the ID and name of each memory store in a workspace on Google Cloud (Anthropic managed). The beta List Memory Stores endpoint, `GET /v1/memory_stores`, supplies them. On this platform the path sits after the project, the `global` location, the workspace and `invoke`, and gcloud prints the access token:

```bash
curl https://claude.googleapis.com/v1/projects/$ANTHROPIC_GOOGLE_CLOUD_PROJECT/locations/global/workspaces/$ANTHROPIC_GOOGLE_CLOUD_WORKSPACE_ID/invoke/v1/memory_stores \
    -H 'anthropic-version: 2026-10-21' \
    -H 'anthropic-beta: agent-memory-2026-07-22' \
    -H "Authorization: Bearer $(gcloud auth application-default print-access-token)"
```

Suppose the reply matches the endpoint's example response:

```json
{
  "data": [
    {
      "id": "memstore_01Wf3kQ8tZxB2mVr7HcJ4aNd",
      "archived_at": null,
      "created_at": "2026-03-15T10:00:00Z",
      "description": "Per-user preferences and project context.",
      "metadata": {},
      "name": "User Preferences",
      "type": "memory_store",
      "updated_at": "2026-03-15T10:00:00Z"
    }
  ],
  "next_page": "page_MjAyNS0wNS0xNFQwMDowMDowMFo="
}
```

The first inventory row pairs `memstore_01Wf3kQ8tZxB2mVr7HcJ4aNd` with "User Preferences". The remaining fields, `description`, `metadata`, `created_at`, `updated_at`, `archived_at` and `type`, are available as extra columns, although `type` simply reads `"memory_store"`.

No `page` parameter was sent, so this reply is the first page. Its `next_page` is a string rather than `null`, and the engineer therefore repeats the call with that string as the `page` query parameter. The inventory is finished when a reply has `next_page` set to `null`. As written, it covers only stores that are not archived; adding `include_archived=true` would list the archived ones too.